Collecting only essential data is the stated reason a protocol writer should think carefully about which vital signs to measure, if any at all. Temperature, pulse, respirations and blood pressure are the examples given, and any particular instructions for taking and interpreting them go into the protocol. A related prompt asks the writer, where appropriate, to define a targeted physical examination, an assessment that may cover height and weight, organ systems, or motor or vision checks. Both prompts come from Section 8.2 of the protocol template in the clinical-trial-protocol skill of Anthropic's anthropics/healthcare repository.